**Q: A draft from a Claude for Legal plugin has `[verify]` next to some citations. That means those came from the model's own knowledge and not a research database, yes?**

Yes. The plugins in Anthropic's Claude for Legal mark citations by where they came from. A citation that arrives through a research connector, such as CourtListener, is tagged with its source. A citation drawn from model knowledge alone is flagged `[verify]`. There is a third signal as well: if no research tool is connected at all, the reviewer note above the deliverable records that sources weren't verified, so the attorney reviewing the draft knows to check them.